**Worked example: a manager's morning with BambooHR and Claude**

This illustrative scenario follows a manager who has connected BambooHR to Claude through the Claude marketplace. It uses situations that the BambooHR listing itself calls useful.

**Before a meeting.** The manager needs figures and asks Claude for headcount and turnover numbers. Claude has two routes to such data. It can run a report that is already saved in BambooHR, or it can build an ad hoc query, meaning a one-off query made for the question at hand, against the company's employee data. The dataset tools on the listing include `get-data-from-dataset-v2`, `get-fields-from-dataset-v1-2` and `get-field-options-v1-2`.

**In the middle of another task.** While drafting a document, the manager has a people question and puts it to Claude. The listing's employee tools include `get-employee`, `get-employee-table-data` and `get-employees-directory`.

**Working through time off.** Several requests have piled up. The manager first asks who is out this week and how much PTO (paid time off) one requester has left, both of which Claude can check. Claude can then approve requests, and it can submit new ones as well. Clearing a backlog of time off requests is one of the uses that the listing names.

**A last check.** Finally the manager asks about a candidate's status. The listing presents this as something that can be done without opening the ATS (applicant tracking system).